Switching models in Claude Code leaves each model's default effort level in place, since the level is stored separately for every model. A user who saves one level for one model and a different level for another finds each model holding its own value after a switch. This per-model saving came with version 2.1.251, as a change to the `/effort` command.